**Short on time. Can I fix our system-message hoisting and our tool removal in one commit and measure at the end?**

Split them into two diffs and measure after each. Both are history edits that fail the Claude API's preserved-thinking prefix check, which requires the conversation before a replayed `thinking` block to be unchanged. If the two fixes land together, you can't attribute a change in the results to either one, and you can't revert one without the other. The working rule is one cause per diff, with a fresh measurement each time: fix the first cause, rerun, record the result, then start on the second.